Partway through signing up for the Claude Console with her work email, a product analyst named Lena is offered the option to join her employer's organization. She hadn't received any invitation and wonders whether she has to accept.

She doesn't. The offer comes from organization discovery: when a business email address matches an organization that an Admin has made discoverable, the Console sign-up flow shows the option to join. Lena can join or continue with a personal account.

What happens if she joins depends on the Admin's setting. Under "Approve automatically," she is added immediately. Under "Require admin approval," her request goes to an admin for review. Discovery isn't available for organizations with single sign-on (SSO) enabled, so they aren't offered this way.